**Q: I've got the company-briefing agent from the Agent SDK workshop's guided demo using tools. How do I turn on the sub-agent stage, and what should change?**

Stage 2 of the guided demo, which is built on the Claude Agent SDK for Python, needs one more switch in `config.py`. Leave the tools switch on:

```python
ENABLE_TOOLS = True
ENABLE_SUBAGENTS = True
```

Re-run `./workshop demo` from the repo root and watch the console for `Task` tool calls, which are how the main agent hands work to sub-agents (workers with their own separate conversations). The main agent, running `claude-sonnet-4-6` in the demo, stops searching and starts coordinating. A `researcher` sub-agent does the digging, and a `fact_checker` sub-agent verifies key claims before they reach your briefing.